**What deterministic controls in Claude Code are for**

Deterministic controls, such as hooks and deny rules that Claude Code applies from configuration, are meant for rules that shouldn't be left to Claude's judgment. These rules needn't be dramatic. They are usually specific to one project and can be very niche, like "never edit the generated client in `src/gen/`" or "always run the license-header script after creating a file". Placed in `CLAUDE.md` or a prompt, either would be followed nearly every time, yet compliance on a given turn stays Claude's call.